A contractor finishing a Python integration for a publishing client has fetched content from an MCP (Model Context Protocol) server. Some replies hold structured data and others hold manuscript prose, and she wants her function to hand back the right form of each without callers having to guess.

She is reading MCP resources, which are data a server exposes for inclusion in prompts. After taking `resource = result.contents[0]` from the session's reply, the end of her `read_resource` function follows this pattern:

```python
if isinstance(resource, types.TextResourceContents):
    if resource.mimeType == "application/json":
        return json.loads(resource.text)

    return resource.text
```

The outer check confirms the resource holds text content. The inner check looks at the MIME type, the label for the content's format: `application/json` is parsed with `json.loads`, which requires `import json`, and other text is returned unchanged.